Before deploying a Claude Enterprise MCP tunnel, have an Owner open the tunnel's page in claude.ai and compare its ID and domain with your configuration. Helm installs keep those values in `values.yaml`, and Docker Compose installs keep them in `.env`. This comparison is done by a person because a mistaken domain goes unnoticed by the tunnel stack's setup component.